**Two deployment directories on one machine**

One machine runs two Docker Compose installs of the same Claude Enterprise MCP tunnel, and an added host extends the first install. Before a certificate authority (CA) is revoked, both directories need a fingerprint printed from inside them, even if one install is stopped. The added host relies on its first host's CA. Helm works likewise, with each install addressed by its own name and cluster context. The collected fingerprints form the list of CAs in use. A research preview tunnel needs release 3.0.0 or later for this procedure.